**Is there a naming rule for the environment variables of a self-hosted Claude Managed Agents server, or must I memorize them?**

For the `secret_store` settings there is one rule: write `CMA_`, then the key in uppercase, with each dot replaced by two underscores. Single underscores inside a key stay as they are.

- `secret_store.address` becomes `CMA_SECRET_STORE__ADDRESS`.
- `secret_store.kubernetes.role` becomes `CMA_SECRET_STORE__KUBERNETES__ROLE`.
- `secret_store.approle.secret_id_file` becomes `CMA_SECRET_STORE__APPROLE__SECRET_ID_FILE`.

Every `secret_store` setting has such a variable, but the rule doesn't extend to single sign-on. `auth.issuers` and `auth.refuse_server_api_key` are file only, so they go in the YAML settings file: `compose.config.yaml` with Docker Compose, or the Helm chart's `server.config` value on Kubernetes. On the Compose stack, avoid setting a variable for a setting that belongs in that file unless setup instructions tell you to.